**The two argument forms of `openTelemetry(...)` in the Anthropic Java SDK**

`openTelemetry(...)` is the method on `AnthropicOkHttpClient.builder()` that controls OpenTelemetry tracing for the client being built. Given a built `OpenTelemetryOptions` object, it configures tracing for that client. Given `false`, it disables tracing for that client. In the first example, `tracerProvider` is an OpenTelemetry tracer provider created earlier.

```java
var client = AnthropicOkHttpClient.builder()
    .fromEnv()
    .openTelemetry(OpenTelemetryOptions.fromEnv().toBuilder()
        .tracerProvider(tracerProvider)
        .build())
    .build();
var quietClient = AnthropicOkHttpClient.builder().fromEnv().openTelemetry(false).build();
```